**Q: What exactly does the "assignment gap check" in `ip-clause-review` test?**

Five things. In the `ip-clause-review` skill from Anthropic's claude-for-legal `ip-legal` plugin, the check applies to agreements where the company should receive the counterparty's IP in work product, and Claude looks at:

1. Present-tense assignment language, such as "hereby assigns"
2. The scope of the assignment
3. A moral rights waiver, for jurisdictions that recognize moral rights
4. A further assurances clause
5. The pre-existing IP carveout, meaning what the counterparty excludes from the assignment

If any of the five is missing or weak, the skill tells Claude to flag it at the top of the review memo with a 🔴 (Critical) or 🟠 (High) severity and to supply a specific redline, meaning proposed replacement wording.